**Field names in `ccr_agent_proxy_credential_updated`**

`ccr_agent_proxy_credential_updated` reports edits to a Claude Tag Bundle credential through its `updated_fields` list in the Activity Feed.

| Credential field | Listed as |
| --- | --- |
| `display_name` | `display_name` |
| `allowed_hosts` | `host_constraint` |
| `auth` | `auth` |

Changing only `path_prefixes` doesn't produce this event; the feed records just `ccr_agent_proxy_rule_updated`. The list is empty if the organization uses a customer-managed encryption key or couldn't be checked for one. The Claude Tag API is a beta for Claude Enterprise organizations only.